**Q: We're still debating whether to hire outside our home country at all. Will the employment-legal international-expansion skill help us settle that?**

It isn't built for that question. The international-expansion skill, part of the employment-legal plugin in Anthropic's claude-for-legal repository, assumes that the expansion is already decided, and it says plainly that it is not a "should we expand?" framework. It is an implementation-planning framework for international hiring, so its work begins after the choice to expand. From there it covers matters such as framing the EOR (employer of record) vs. entity decision and drafting questions for tax, finance and HR.